In Mei's tutoring app, students stare at a blank panel until the agent's whole reply lands at once. She wants text to appear while it is being written.

Claude Managed Agents (beta) on Amazon Bedrock offers previews on the session event stream. A connection opts in with the `event_deltas[]` query parameter:

```
GET /anthropic/v1/sessions/{session_id}/events/stream?event_deltas[]=agent.message
```

The connection then receives `event_start`, which opens a preview of a buffered event (the complete event that arrives later) and carries only that event's type and id. Zero or more `event_delta` events with the same event id follow, and normally the buffered event with that id concludes the preview.

Connections that don't opt in get neither event, and neither one ever appears in event history. Mei can open a message bubble at `event_start` and grow it with each delta, but she can't replay the previews from history.